During busy hours, developers at a media agency see Claude Code give up immediately with an error. The person running their gateway had told throttled clients to come back in two minutes, expecting them to wait quietly.

The `retry-after` response header explains the behavior. Claude Code waits at least the stated time before its next automatic retry, but a value above 60 ends the retries and surfaces the error right away. That cutoff applies outside `CLAUDE_CODE_RETRY_WATCHDOG` sessions. A value of 120 therefore stops retrying in these developers' ordinary sessions.

If the operator wants to avoid that cutoff, the value should be 60 or lower. The format matters too: a gateway should return integer seconds, not an HTTP date.

```
retry-after: 30
```